A web team lead at a travel company has many hands on one site: marketers changing copy, designers adjusting layouts, developers adding features and, lately, AI agents making edits too. He wants all of them able to work while he keeps some control over changes.

Webflow is one answer. On November 4, 2026, Anthropic announced it as a new listing on Claude Marketplace, its catalog of partner tools and services, among the tools for marketing and creative work. Anthropic says that Webflow provides built-in tools to build, manage and optimize websites.

The four groups on his site are the ones that Anthropic names: Webflow helps marketers, designers, developers and agents make changes. It does so with controls and governance built in. The team lead can request to buy from Webflow's listing on Claude Marketplace.